**Q: Duplicate check on QuickBooks rows: what should Claude do first?**

Group the rows by transaction id. The month-end-prep skill in Anthropic's small-business plugin tells Claude to group rows by the ledger's transaction id, which is `TxnID` in QuickBooks, before it flags any duplicates. After grouping, Claude is to compare only transactions with distinct IDs. The reason is that one purchase divided across several general ledger categories is exported as several rows with the same vendor and date, all under one `TxnID`. Those rows are splits of a single transaction, and the skill says splits of the same transaction are never duplicates.